**Q: Say an email arrives titled "Your sync settings changed". That has "sync" in the subject, so will the meeting listener in the Claude Agent SDK email agent demo star it and ping me about a meeting that doesn't exist?**

Matching a subject keyword ("meeting", "schedule", "call" or "sync") only gets the email as far as the model call. The Meeting Request Extractor, a TypeScript listener for incoming mail, asks Claude through `context.callAgent` whether the email is a meeting request and stores the structured answer in `details`. Right after that call it runs a second check:

```typescript
if (!details.isMeetingRequest) return;
```

When the boolean `isMeetingRequest` comes back false, the handler exits there. You get no notification, no "meetings" label and no star.